An events coordinator keeps a pinned briefing about an upcoming conference and pastes it into Slack each time she asks @Claude for help, assuming it forgets everything once a job is done. She also wonders whether details from her channel could spill into unrelated ones.

Claude Tag, the Slack integration in beta for Team and Enterprise plans, remembers context in order to do its work. Channel memory and workspace memory are retained rather than discarded after each task, so relevant information from her channel can carry over to the next request.

That memory has limits and oversight. Memory and activity respect channel boundaries, and admins can review or delete what Claude remembers. If something about the conference should no longer be kept, she can ask an admin to look at the stored memory and remove it.